A graduate student on a tight budget would like AI drafts that sound like him, but he wants to try the idea before paying anything. He needs to know where the free part ends.

Idiolect, the Claude marketplace plugin for writing in a user's own voice, draws the line in its listing. Three things are free: capturing a voice from a few pieces of real writing, getting a voice card, and scoring text. Full ghostwriting is unlocked by the Pro tier. The student can therefore supply some of his writing, receive his voice card and have text scored on LUAR, the voice-fidelity metric that Idiolect uses, all at no cost. He would move to Pro only if he wants the full ghostwriting.